A migration script at a pet-insurance comparison site throttles itself to 500 requests a minute. Reading and updating Claude Managed Agents (beta) agents at that pace goes smoothly. The step that sets up new agents and vaults at the same pace starts drawing `429` responses.

Managed Agents splits calls on Agents, Sessions and Vaults into two groups, each limited per organization in requests per minute (RPM). Create operations are capped at 300 RPM. All other operations on those resources get 600 RPM, twice as many. A rate of 500 fits under the second limit and exceeds the first.

The script needs a separate, slower throttle for Python SDK calls such as `client.beta.agents.create`, `client.beta.sessions.create` and `client.beta.vaults.create`, kept within 300 a minute across the whole organization. Environments aren't in either group and have limits of their own.